**Q: We sometimes move a conversation to a different Claude model partway through, or to another platform. I've been deleting the thinking blocks first because I assumed they'd be incompatible and cost us money. Is that necessary?**

You can stop deleting them. Thinking blocks, the parts of a response that carry Claude's thinking, can go to another model or another platform. The rule is to pass them along unchanged. If the receiving model can't read a particular block, the API drops that block and doesn't bill you for it. Your code therefore needn't filter out unreadable blocks to avoid paying for them. Don't assume that every switch preserves the reasoning, because a dropped block's reasoning isn't available to the model that couldn't read it.